**Design note: change the library or change the app's signing algorithm?**

*Context.* A web app built on NextAuth.js v4 adds Sign in with Claude, a beta feature. The ID tokens come signed with ES256, the library is expecting RS256, and the tokens are rejected.

*Options.* Three approaches resolve a mismatch, and the rule is to take the earliest one that fits: set the library to ES256 when it can verify ES256, switch the app to RS256 in the Claude Console when it can't, and write the verification by hand when no library selects the key.

*Decision.* NextAuth.js v4 has a setting for this, so the first approach applies. Add `id_token_signed_response_alg` with the value `ES256` to the provider's `client` option. Had the app used `openid-client` v5, the identical key and value would go in the client's metadata.

*What the Console switch would involve.* If the team later adopts a verifier that lacks ES256 support, the second approach becomes the right one, with these consequences:

- The change can need as long as 2 minutes, and tokens in that interval might use either algorithm. Accepting both avoids trouble, whereas a single-algorithm library might reject a sign-in.
- Refreshes are covered along with sign-ins, so the verifier has to handle the new algorithm on both paths.
- The `sub` claim is unchanged by the switch.
- Refresh tokens are not revoked by the switch.

*Not chosen.* Manual verification is unnecessary here, because configuring the existing library is enough.